**Five mistaken beliefs about SPIFFE federation with the Claude API**

In Workload Identity Federation, a SPIFFE workload presents a JWT-SVID (a signed JSON Web Token naming the workload) and receives an Anthropic access token. A federation issuer supplies the signing keys, and a federation rule decides which tokens match.

**"Anthropic must be able to reach `issuer_url`."** That is false for `inline` mode, where the URL is only compared with the token's `iss` claim. The operator fetches the OIDC Discovery Provider's JWKS endpoint, such as `https://oidc-discovery.prod.example.com/keys`, and registers the contents of its `keys` array.

**"Old inline keys lapse by themselves."** A stale key in an inline JWKS remains trusted indefinitely. Superseded keys have to be deleted after the tokens they signed expire, and a new key has to be present before workloads start using it. By default SPIRE rotates JWT signing keys on its CA's schedule, `ca_ttl`, which is 24 hours.

**"`token_lifetime_seconds` sets how long the JWT-SVID lasts."** The field, 600 in a typical rule, is the lifetime of the Anthropic access token that the exchange returns. The SDK refreshes that token automatically.

**"A namespace wildcard is a harmless default."** A `subject_prefix` of `spiffe://prod.example.com/ns/inference/*` is right only if all workloads registered below that path should map to one Anthropic service account. Otherwise the prefix should be as specific as the workload allows.

**"Every SDK can fetch the token without spiffe-helper."** Skipping that sidecar means passing the SDK a token provider, which depends on a SPIFFE Workload API client library in the application's language. Python has py-spiffe and Go has go-spiffe, both mature. The Anthropic Java SDK does not accept a token provider, so Java reads the JWT-SVID from a file.